For a CI/CD pipeline, the trigger is pull request creation or update, the review is skipped when one already exists, and the command posts its results as a comment:

```bash
/code-review --comment
```

A developer working by hand follows a different order: open the PR, run plain `/code-review` to read feedback in the terminal, fix what it finds, post with `--comment` if desired, then merge. Both workflows are documented for Anthropic's Code Review Plugin.